**Worked example: a Claude CMEK key built with the gcloud CLI**

An engineer prepares a customer-managed encryption key (CMEK) in Google Cloud KMS for a Claude Platform organization. The sample project is `acme-prod`, the key ring is `claude-ring`, and the key is `claude-key`. The Cloud KMS API is already on, and the engineer holds `roles/cloudkms.admin`. An equivalent set of permissions to create key rings and keys and set IAM policy on them would also serve.

The key ring comes first, unless one exists to reuse. `<ORGANIZATION_UUID>` stands for the Anthropic organization ID in lowercase.

```bash
gcloud kms keyrings create claude-ring \
  --project=acme-prod \
  --location=us-east5

gcloud kms keys create claude-key \
  --project=acme-prod \
  --location=us-east5 \
  --keyring=claude-ring \
  --purpose=encryption \
  --protection-level=hsm \
  --labels=anthropic-org-<ORGANIZATION_UUID>=true
```

Dropping `--protection-level=hsm` would give the key software protection.

Anthropic's service account then receives two roles on the key, one per command:

```bash
gcloud kms keys add-iam-policy-binding claude-key \
  --project=acme-prod \
  --location=us-east5 \
  --keyring=claude-ring \
  --member="serviceAccount:anthropic-cmek-client-us@gcp-anthropic-cmek-clients.iam.gserviceaccount.com" \
  --role=roles/cloudkms.cryptoKeyEncrypterDecrypter

gcloud kms keys add-iam-policy-binding claude-key \
  --project=acme-prod \
  --location=us-east5 \
  --keyring=claude-ring \
  --member="serviceAccount:anthropic-cmek-client-us@gcp-anthropic-cmek-clients.iam.gserviceaccount.com" \
  --role=roles/cloudkms.viewer
```

The final command retrieves the full resource name, the value needed to add the key in Claude:

```bash
gcloud kms keys describe claude-key \
  --project=acme-prod \
  --location=us-east5 \
  --keyring=claude-ring \
  --format="value(name)"
```

For these sample values the name is `projects/acme-prod/locations/us-east5/keyRings/claude-ring/cryptoKeys/claude-key`. The engineer passes that string to the Organization Admin, who adds the key in the Claude Console.